**Can I view and adjust the rate limits of one specific workspace from code, using the Anthropic Python SDK?**

You can, with the beta resource `client.beta.organization.workspaces.rate_limits`. To view them, call `list(workspace_id, **params)`. It sends GET /v1/organizations/workspaces/{workspace_id}/rate_limits and returns `SyncPageCursor[BetaWorkspaceRateLimit]`.

A change targets one rate limit by its ID: `update(rate_limit_id, *, workspace_id, **params)` sends POST /v1/organizations/workspaces/{workspace_id}/rate_limits/{rate_limit_id} and returns a `BetaWorkspaceRateLimit`. In `update`, the rate limit ID is positional and `workspace_id` is keyword-only. Below, `params` is a dictionary of the values you are changing.

```python
limits = client.beta.organization.workspaces.rate_limits.list(workspace_id)

updated = client.beta.organization.workspaces.rate_limits.update(
    rate_limit_id,
    workspace_id=workspace_id,
    **params,
)
```